An engineering manager is estimating how long two junior C++ developers will need to get productive on the graphical front end of a video tool. He also wonders whether one toolkit will run noticeably faster or suit newer C++ style better.

The Video SDK Linux guide in the partner-built Zoom plugin (anthropics/knowledge-work-plugins) gives its own ratings for Qt and GTK, the two GUI frameworks it covers for Zoom Video SDK apps. On modern C++, it lists "Better support" for Qt and "Good support" for GTK. On performance, Qt is rated "Slightly better" and GTK "Good". The learning curve is "Moderate" for both.

For the schedule, ramp-up time gives no reason to favour either framework, according to the guide. The differences lie in language support and speed, where Qt leads, and the guide describes the performance lead only as slight.